`extra_body` takes a dict that the `anthropic` Python SDK merges into the request JSON as-is. On 1.x, where `temperature=` is no longer a keyword of `messages.create()`, it can carry the value instead. The move is appropriate only when three conditions hold together: the code sends Claude API version `2023-06-01`, the pinned model accepts the setting (as `claude-sonnet-4-6` does), and the code visibly depends on it.

```python
# 0.x
client.messages.create(..., model="claude-sonnet-4-6", temperature=0.2)

# 1.x
client.messages.create(..., model="claude-sonnet-4-6", extra_body={"temperature": 0.2})
```